**A Claude Tag thread keeps its starting configuration**

A Claude Tag thread in Slack holds on to the skills, plugins, and custom instructions that were in place when it began. Over weeks, those can fall out of step with the organization's current setup. The old thread may then fail on every retry even though new threads work. Further retries there usually fail the same way; sending `@Claude !restart` in the thread brings in the current configuration.